A Python developer is helping her nephew with a Java homework problem and doesn't want Claude to apply her usual coding preferences or conclude that she has switched languages. Disabling Claude's memory for her whole account would be overkill, because memory can be turned off for a single chat or Claude Cowork task.

She opens a new chat, clicks the "+" menu, and turns off "Memory" before sending the first message. Claude won't use or add to her memory there, and her other chats and tasks aren't affected. The setting is fixed when the chat or task starts and can't be changed later, so a different choice means starting a new chat. This option is available on the web, Claude Desktop, and the latest version of Claude Mobile.